When his company's Zoom Team Chat app misbehaves, a support engineer at an accounting software vendor struggles to trace one failed action through the logs. His first idea is to have the app write out everything it receives and sends, in full.

The security guidance in the team-chat skill of the partner-built Zoom plugin (anthropics/knowledge-work-plugins) recommends something narrower: "Log request IDs and correlation IDs (but avoid logging tokens / PII)." A request ID identifies a single request, and a correlation ID links related requests or log entries together, which is what the engineer needs for tracing. Tokens are the credentials that grant access, and PII is personally identifiable information. Both should stay out of the logs. Under this advice, he would record the two kinds of ID and leave tokens and personal details out of the log lines.